**Should the advisor be consulted when no code gets written?**

*I figured the advisor tool only matters before file edits. My users also ask things like which architecture to pick. Is a consult wasted there?*

Anthropic's prompts take the opposite view. For the advisor tool (beta, Claude API), which lets an executor model consult a stronger one, both the alternative coding prompt for Claude Haiku 4.5 and the checkpoint prompt for Opus executors say to call the advisor on design, architecture and risk questions that touch no file. When the reply would be analysis or a recommendation with no other tool calls, the consult comes first, because a second opinion is worth the most on that judgment. The Opus version adds an exception: simple factual lookups and arithmetic get answered directly.